A remote MCP (Model Context Protocol) server, hosted on the internet, is what to build when the people who need your system use chat in the Claude app on the web, desktop, or phone. It is also the choice when users span more than one setting, such as chat, Claude Code, or an app built with the Claude API. An existing command line tool (CLI) does not change this, because a CLI works mainly in Claude Code.